Wei likes being quizzed hard on subjects he knows, but a new course has him lost and he wants things explained today. He also has a stack of outlines laid out his own way and hopes new ones will match.

The law-student plugin in Anthropic's claude-for-legal repository handles both wishes. Its learning style, drill-me or explain-to-me, is set at cold-start, the first-run interview about the student's classes, bar jurisdiction, learning style and materials. The style can be switched per session, so Wei can use explain-to-me today and drill-me another time. Case briefs and outlines use the student's own format, so he should point the interview at his existing outlines:

```
/law-student:cold-start-interview
```

In both modes, the case-brief skill gives the template and pushes back on what Wei wrote. It doesn't brief the case for him.